**Q: I built a Claude Code plugin with one skill in it. Are plugins only a way to package skills, or can I put other things in there?**

They hold much more than skills. A Claude Code plugin is a directory that Claude Code loads as one unit, and alongside skills it can carry agents, hooks, MCP servers, LSP servers, and user configuration. You can combine these components however you like, and no particular one is mandatory.

Several of them have a set location under the plugin root, which is the plugin's own directory:

- Skills: `skills/`
- Agents: `agents/`
- Hooks: `hooks/hooks.json`
- MCP servers: `.mcp.json`

User configuration is defined through the plugin's `userConfig` options. Note that plugin agents ignore the `permissionMode`, `hooks`, `mcpServers`, and `initialPrompt` fields, so an agent that sets those should stay in `.claude/agents/`.